**One matching rule is enough: reading a pass on an SSH host**

Suppose an SSH host's Claude Code managed settings contain a rule that the organization also sends through Claude Desktop, while replacing other parts of the organization's policy. Claude Code lists that one rule as managed policy, and that is enough for Claude Desktop to count a pass. A failure wouldn't have stopped the remote session either. Both outcomes rest on what Claude Code reports about itself from the host, so neither proves what is enforced. This is how the policy check for SSH remote sessions works in Claude Desktop 3.6556.1 and later.